**Note to Counsel: Terms and Confirmations for Enterprise Frontier Safeguards**

This note summarizes what a legal reviewer should know before a company accepts terms or makes confirmations for Anthropic's Enterprise Frontier Safeguards (EFS), including when it applies from a software vendor's link.

**Status and governing terms.** EFS is a beta offering. It is available under the company's agreement with Anthropic, examples being the Internal use only terms, the Commercial Terms of Service and the Service Specific Terms.

**Permitted use.** By default, EFS serves the organization's internal use only. Extending it to the company's own customers is possible only once Anthropic approves the company to offer it to them.

**Health information.** Two bars apply. An organization that has HIPAA readiness turned on is excluded from EFS. On Claude Platform, accepting the terms grants access only where the organization does not process protected health information (PHI).

**Effect of a Business Associate Agreement (BAA).** A BAA with Anthropic does not lift the PHI restriction. It also narrows the choice of platform: for a company with a BAA, EFS is not currently available on Claude Models on Google Cloud (Google managed) or on Amazon Bedrock.

**BAA combined with Legacy Zero Data Retention (ZDR).** A company holding both uses EFS in a new organization. It should make no confirmation that its current organization is free of PHI. That instruction covers both channels: the Verification Portal, which is Anthropic's site for applying to programs, and the company's Anthropic account team.

Reviewers should therefore establish whether a BAA and Legacy ZDR are in place before anyone confirms an organization's PHI status.